Getting a custom workflow into colleagues' hands takes a deliberate step, because Claude does not share a user's plugin with their team on its own. Members of Team or Enterprise plans can select Share and pick particular recipients. Other routes are asking an admin to provision the plugin for the whole organization, putting it on GitHub where teammates can pick up later versions, or handing over the `.plugin` file directly. A plugin is the bundle of skills and other files that encodes how Claude does a job.